**`$` in Claude Code mod hooks**

`$` is the first argument of every hook in a Claude Code mod, and it holds the mods API, the methods that a mod calls to act. A hook is a function that runs when an event fires. The methods on `$` are grouped in namespaces, among them `$.ui`, `$.fs`, `$.command`, `$.tool` and `$.http`. This JavaScript hook reaches the `$.command` namespace through that first argument:

```javascript
on('session.start', async ($, e, next) => {
  await $.command.register({ name: 'standup', description: 'Summarize what changed today', argumentHint: '[days]' })
  return next(e)
})
```